`messages.append({"role": "assistant", "content": first.content})` is the Python line that preserves Claude's earlier reasoning in a Messages API conversation. It adds the whole previous response, including thinking blocks, which hold that reasoning. The blocks must stay unchanged, even empty ones, and they are required when returning tool results.

```python
messages = [{"role": "user", "content": "Which plan is cheaper over a year: $9 monthly or $99 annually?"}]

first = client.messages.create(
    model="claude-opus-5-6",
    max_tokens=16000,
    thinking={"type": "adaptive"},
    messages=messages,
)

messages.append({"role": "assistant", "content": first.content})
messages.append({"role": "user", "content": "What if I cancel after eight months?"})
```